**Put `*` in `allowedEgressHosts`, never set `allowedWorkspaceFolders`. Are Code session shell commands in Claude Desktop still sandboxed?**

They are not. With that exact combination, a `*` entry in `allowedEgressHosts` together with an unset `allowedWorkspaceFolders`, Claude Desktop enables neither the network sandbox nor the filesystem sandbox for Code sessions. This comes from your configuration rather than from the machine, so it holds even on macOS, where both sandboxes otherwise apply, and on a Linux device that has `bubblewrap` and `socat` installed.

In Code sessions, `allowedEgressHosts` is the key that produces the network sandbox and `allowedWorkspaceFolders` is the key that produces the filesystem sandbox. Under the `*` configuration, shell commands run unsandboxed and can read files outside the session's working directories.